**Q: Can web search and web fetch each get their own usage cap in one Anthropic Python SDK call, with citations turned on?**

A: Yes. Pass both tool definitions in the `tools` list of a single `client.messages.create` call, each with its own `max_uses`. Web search finds pages, and web fetch retrieves their full content.

```python
client = anthropic.Anthropic()

response = client.messages.create(
    model="claude-opus-5-6",
    max_tokens=4096,
    messages=[
        {
            "role": "user",
            "content": "Find recent articles about quantum computing and analyze the most relevant one in detail",
        }
    ],
    tools=[
        {"type": "web_search_20250305", "name": "web_search", "max_uses": 3},
        {
            "type": "web_fetch_20250910",
            "name": "web_fetch",
            "max_uses": 5,
            "citations": {"enabled": True},
        },
    ],
)
print(response)
```

This Messages API request to `claude-opus-5-6` caps search at 3 uses and fetch at 5. The `citations` setting sits on the `web_fetch` definition, and `web_fetch_20250910` is the basic version of the fetch tool.